At a craft brewery, the batch tracker saves each fermentation summary to a temporary path, reopens it, and only then shows the text on a tablet. The summaries are files that Claude's code execution tool produced.

The temporary file isn't needed. In Anthropic's Python SDK (0.124.0 or later, no beta header), the Files API call `client.files.download(...)` returns a content object that can be consumed in three ways:

```python
file_content = client.files.download("file_011CNha8iCJcU1wXNR6q4V8w")
summary = file_content.text()               # text in memory
# or: file_content.read()                   # bytes in memory
# or: file_content.write_to_file("output.txt")  # saved to disk
```

The tablet view wants `text()`. Code that needs raw bytes calls `read()`, and an archive step uses `write_to_file(path)`. Both `read` and `text` are methods, so the parentheses are required.

Only files created by the code execution tool or skills can be downloaded; the brewery's own uploads can't. Amazon Bedrock and Google Vertex AI don't offer the Files API.